**The trial looked free because nothing was enforced**

A team adds the `thinking-binding-controls-2026-08-01` beta header to its Claude API traffic, sees no dropped reasoning, and concludes that enforcing preserved thinking costs nothing. That conclusion is unsupported. On requests that get no error, the header by itself labels failed prefix checks (history changed before a replayed `thinking` block) as `thinking_mismatch_allowed` and keeps every block. Such labels are good for discovering history edits in production traffic. Pricing enforcement takes an explicit setting, spelled exactly `block_binding.prefix_mismatch_behavior`; production code should use no other spelling.